**Q: I'm new to Duvo. As I understand it, the Claude plugin can set up new agents as well as watch existing runs. Have I got that right?**

You have. The Duvo plugin in the Claude marketplace can start and monitor agent runs in a connected Duvo workspace, and its tool list also has tools for building agents out. `createAgent` creates an agent, `createAgentFolder` creates an agent folder, and `createAgentCaseTrigger` creates a case trigger for an agent. A fourth agent tool, `consumeAgentSuggestion`, deals with agent suggestions. These fit the plugin's stated purpose, which is to "Create, monitor, and manage your Duvo automations."